The change log of the text editor tool, which gives Claude file viewing and editing through the Messages API, contains four versions. From oldest to newest:

1. `text_editor_20241022`, dated October 22, 2024
2. `text_editor_20250124`, dated March 13, 2025
3. `text_editor_20250429`, dated April 29, 2025
4. `text_editor_20250728`, dated July 28, 2025

These identifiers are tool versions, and a request selects one in the `type` field of its tool definition.